**Q: For cURL against Claude Models on Google Cloud (Google managed), the version goes in a header, and `vertex-2023-10-16` is the only allowed value, right?**

Both parts need correcting. On this offering, a cURL request carries the version as an `anthropic_version` field inside the JSON body, and not as a header. The field also has two valid settings: `vertex-2023-10-16`, or the API version `2026-10-21`. Here is a body with the second:

```json
{
  "anthropic_version": "2026-10-21",
  "max_tokens": 1024,
  "messages": [{"role": "user", "content": "Hey Claude!"}]
}
```

No `model` field appears, because the Agent Platform endpoint URL names the model. If you use the Anthropic SDK, it fills in `anthropic_version` for you.